A chart with two axes can suggest a correlation and so mislead its readers, which is why it should be used with caution and with clear labels on both axes. Three-dimensional charts are treated more strictly and should never be used, as they add no information and distort perception. These two warnings appear among the charts to avoid in the data-visualization skill of Anthropic's Data Analyst plugin, in the GitHub repository anthropics/knowledge-work-plugins.